**`too_many_listed_tag_values`**

`too_many_listed_tag_values` is a `400` error code that the Claude Admin API returns in the project tags beta. It means that a tag key's list of values is at its limit on active values. An owner can archive values in claude.ai to address it. Look for the code in the response's `error.details.error_code` field.